**`client.beta.messages.batches.results` (Python SDK)**

`client.beta.messages.batches.results(batch_id)` gives access to the individual results of a Message Batch, a group of Messages requests submitted together through the Message Batches API. It sits in the `beta` namespace of the Anthropic Python SDK, and you iterate over it with a `for` loop. In the Claude Cookbook batch processing example of October 8, 2024, the loop runs only once the retrieved batch's `processing_status` equals `"ended"`.

```python
import anthropic

client = anthropic.Anthropic()
batch = client.beta.messages.batches.retrieve(batch_id)
if batch.processing_status == "ended":
    for result in client.beta.messages.batches.results(batch_id):
        print(f"\nResult for {result.custom_id}:")
```